**Years from now I might need to know which key was signing Anthropic's Access Transparency checkpoints on some past date. Will old keys still be documented?**

Yes. When a signing key for the transparency log (beta) is retired, Anthropic leaves it in the published key fingerprints table along with its service dates. Entries for retired keys are not deleted.

That matters because a key absent from the table is not legitimate. Since retired keys stay listed, a key that signed one of your saved checkpoints (the signed commitments to the log's contents) can still be matched to a published fingerprint after it stops signing. In a planned rotation, earlier keys also remain in the `log_keys` array from `GET /v1/compliance/transparency_log/keys`, so a checkpoint saved before the rotation keeps verifying.